# Design note: how Claude Code limits `headersHelper` commands

Claude Code 2.1.238 (August 20, 2026) set rules for when a `headersHelper` may run and what it inherits. The setting appears in two places: plugin marketplaces and MCP (Model Context Protocol) server configuration.

**Plugin marketplaces.** The release let a url marketplace, or a single entry in a marketplace's catalog, declare a `headersHelper`. This is a command that mints HTTP headers, such as a short-lived token, for catalog fetches and same-origin archive fetches. A helper on a catalog entry was limited to two moments, installing and updating that plugin, and it ran only after its command had been shown. `claude plugin install` and `claude plugin update` asked `[y/N]` at that point unless `-y` was passed.

**Folder trust for MCP.** Two kinds of configuration began to require that the folder's trust dialog had been accepted:

- an MCP `headersHelper` in a project `.mcp.json`
- inline MCP servers in project agent files or in `--add-dir` agent files

The requirement also covered non-interactive runs under `claude -p`.

**Environment and working directory.** The treatment of an MCP helper came to depend on where it was defined:

| Where the MCP `headersHelper` comes from | Change in 2.1.238 |
|---|---|
| Project `.mcp.json`, plugin or agent file | Ran without inherited credential environment variables |
| User, managed or claude.ai scope | Ran from the Claude config directory |

**Inspecting servers.** A related change affected the commands that report on MCP servers. `claude mcp list` and `claude mcp get` stopped connecting to disabled servers for a health check and labeled them `⊘ Disabled` instead.